Someone holding a stolen device can get back into Claude after its owner has been signed out, if the device's identity provider session or the owner's mailbox is still reachable. For that reason, a Claude Enterprise administrator deals with the identity provider first, either ending the person's session there or disabling their account. Only afterward comes the member lookup and the Claude-side sign-out, done through the Admin API with `POST /v1/organizations/users/{user_id}/sign_out` (in beta).